"Tool use with Claude" is a section of the Claude Academy course "Claude on Google Cloud". It teaches how to extend Claude with custom tools and functions, enabling it to interact with external functions and APIs. Learners build apps with function calling, multi-turn tool interactions and batch tool calling, and they make use of built-in utilities.